**`Found N new diagnostic issues in M files (ctrl+o to expand)`**

This line appears in a Claude Code conversation under an edit that introduced an error, and it means the language server of a code intelligence plugin started. You can produce it on purpose to confirm a new plugin works: ask Claude to introduce a type error in a file of the plugin's language and then fix it, and look for the line beneath the edit that added the error.